**Case study: three workloads on Claude Sonnet 5.6**

An online bookshop (a made-up example) runs three jobs on Claude Sonnet 5.6, the model positioned as the best combination of speed and intelligence. The team must pick an effort level for each. Effort sets how many tokens Claude spends on a response, and this model accepts all five levels: `low`, `medium`, `high`, `xhigh` and `max`.

The general guide gave them a first guess. It pairs `low` with simpler tasks where speed and cost come first, subagents being one example. It pairs `medium` with agentic tasks that balance speed, cost and performance, and `high` with complex reasoning, difficult coding problems and agentic tasks. A model's own recommendations override that guide where the two differ, and for Claude Sonnet 5.6 the advice is to set `medium` explicitly and then test other levels on real tasks. All three jobs therefore began at `medium`.

**Tagging new titles.** This simple job was the candidate for `low`. The team knew the trade: at `low`, Claude Sonnet 5.6 uses fewer tokens but checks its work less, so they compared tag accuracy before adopting it.

**Order-lookup agent.** Here the concern was tools. Effort applies to tool calls and function arguments as much as to text, so a lower level brings fewer and terser calls. The team decided to count lookups per conversation in any trial below `medium`.

**Debugging the pricing engine.** One engineer proposed going straight to `max`. The team declined. On Claude Sonnet 5.6, `max` can consume many more tokens for no gain, and the recommended order when `medium` falls short is to try `high` and `xhigh` first.